A project has changed hands at a construction firm. One person has left the job, another needs a different role on the shared Zoom document, and the IT administrator wants to script both changes. The Zoom Docs API addresses a single collaborator through a path that names both the file and the person:

```
DELETE /docs/files/{fileId}/collaborators/{collaboratorId}
PATCH  /docs/files/{fileId}/collaborators/{collaboratorId}
```

DELETE removes the collaborator from the file, and its operation ID is `RemoveACollaborator`. PATCH modifies the collaborator's role on the file, and its operation ID is `ModifyCollaboratorRole`. He uses DELETE for the person who left and PATCH for the one whose role changes, in both cases after the base URL `https://api.zoom.us/v2`. These entries appear in the Zoom Docs reference of the Zoom plugin in Anthropic's knowledge-work-plugins repository.